**Should we roll back? Our benchmark for automated code review, built around an older Claude model, shows Claude Opus 4.8 reporting a smaller share of the planted bugs.**

Inspect the harness first. The share of real bugs that get reported is recall, and lower recall can appear initially when a code-review harness was tuned for an earlier model. On Claude Opus 4.8 this is likely a harness effect, not a capability regression. The model is meaningfully better at finding bugs than prior models, with both higher recall and higher precision in Anthropic's internal evals.

Check your review prompt for lines such as "be conservative" or "only report high-severity issues." Claude Opus 4.8 might obey them more faithfully than earlier models did, identifying a bug and then leaving it unreported because it falls below the bar you stated.